**Q: Where do I click to hook Vercel up to Claude Tag? I have the access token ready.**

Open **Organization settings > Claude Tag > Claude's connectors** (https://claude.ai/admin-settings/claude-tag?access=connectors), click **Add**, and select **Vercel**. Fill in the connect form: your Vercel token goes in "Claude's access token", and "Allowed websites" is preset to `api.vercel.com`. Click **Connect** to save the connector.

Pause before that last click if Vercel should not be available everywhere. The first credential you add for a service from the Claude's connectors tab is on in every workspace and channel as soon as you save it, so check where a new connector applies first if you want narrower reach.